**Q: We rotated signing keys and our C# MCP server rejected brand-new tokens with 401 for a few minutes, then recovered by itself. Why, and can I shorten that?**

That comes from how ASP.NET Core's JWT bearer authentication refreshes keys. It downloads the authorization server's signing keys again every 12 hours, or when it meets a key it doesn't know. Until that download finishes, a token signed with the unknown key gets a `401`. By default it refreshes this way at most once every five minutes, so a new key can be refused for that long.

The MCP authorization guide's C# server on .NET 10 shortens the wait with one setting in `AddJwtBearer`:

```csharp
options.RefreshInterval = TimeSpan.FromSeconds(30);
```

A `401` is still possible for an unknown key while the download is in progress.